# Self-check quiz: leaving Claude Haiku 3 and Claude Haiku 3.5 for Claude Haiku 5.5

Each question concerns Messages API code. Answer before you read on.

**1. A team plans to keep Claude Haiku 3.5 by moving its calls from the Claude API to Amazon Bedrock. Does that work?**
No. Claude Haiku 3.5 and Claude Haiku 3 are both retired on the Claude API, on Amazon Bedrock and on Claude Models on Google Cloud (Google managed).

**2. A service never called Claude Haiku 4.5. Can it skip the Haiku 4.5 migration changes?**
It can't. Those changes, such as removing `temperature`, `top_p` and `top_k` and replacing assistant prefill, come first. The items specific to the older models follow.

**3. One job sends `claude-3-5-haiku-latest`, another `claude-3-5-haiku-20241022`, and a third `claude-3-haiku-20240307`. How many replacement IDs are needed?**
One. All three become `claude-haiku-5-5`. The first string is an alias of the second, and the third is Claude Haiku 3.

**4. Which platform does `claude-3-5-haiku@20241022` belong to, and what replaces it?**
It is the Claude Haiku 3.5 ID on Claude Models on Google Cloud (Google managed). Its replacement there is `claude-haiku-5-5`. On Amazon Bedrock, use the Claude Haiku 5.5 ID listed for that platform.

**5. A response handler branches on `stop_reason`, the field that says why a response ended. Which branches should the migration add?**
Add `refusal` and `model_context_window_exceeded`. Code written for Claude Haiku 3 or Claude Haiku 3.5 should handle both once it calls Claude Haiku 5.5.